**Q: I passed the member's email address in the sign-out URL and got a 400. What else produces 400, 403 or 404 there?**

The path needs the member's `id`, which starts with `user_` and comes from `GET /v1/organizations/users`. For the Claude Enterprise Admin API's beta endpoint `POST /v1/organizations/users/{user_id}/sign_out`:

| Status | Cause |
| --- | --- |
| 400 | The `id` doesn't start with `user_`, or the `anthropic-beta` value is missing (the message names it) |
| 400 `organization_not_enrolled_in_beta` | Your organization doesn't have the endpoint |
| 403 | The key doesn't carry `write:members` |
| 404 | Your organization has no member with that ID |

Raw HTTP requests need the header below, which the SDK and CLI add for you:

```
anthropic-beta: admin-user-sign-out-2026-10-08
```